# Acceptance criteria for an agent that signs in as itself

**Story.** As the owner of a support agent in Claude Managed Agents, I want proof that its `wag` credential works. The credential is a workload authorization grant (beta), which lets the agent call an MCP server under its own identity.

**Evidence we don't accept**

- A successful create response. The MCP server isn't contacted when the credential is created.
- The validation endpoint for OAuth credentials. It doesn't support the `wag` type.
- A turn that simply finishes. After a failure while connecting, the turn continues without the server's tools.

**Given** a session that references the vault holding the credential,
**when** we send a message that requires one of the server's tools, and confirm the tool call if it needs approval,
**then** all of these hold:

1. The session's events include an `agent.mcp_tool_result` event containing the tool's output.
2. That event doesn't have `is_error` set (`isError` in Java and PHP, `IsError` in C# and Go). The flag is how the session reports a token that couldn't be obtained, or was rejected, during a tool call.
3. No `session.error` event appeared for this server. Type `mcp_authentication_failed_error` would mean a refused grant or token, and `mcp_connection_failed_error` would mean that the token endpoint was unavailable.
4. If the MCP server offers logs or a dashboard, the call is listed under the agent we expect.

Criterion 4 is marked not applicable for servers that provide neither.